`fromEnv()` in the Anthropic Java SDK reads three settings, and each can be supplied under either of two names, one a system property and one an environment variable:

| Setting | System property | Environment variable |
| --- | --- | --- |
| API key | `anthropic.apiKey` | `ANTHROPIC_API_KEY` |
| Auth token | `anthropic.authToken` | `ANTHROPIC_AUTH_TOKEN` |
| Base URL | `anthropic.baseUrl` | `ANTHROPIC_BASE_URL` |

When both names in a row are set, the system property wins. The method is called on `AnthropicOkHttpClient` and returns the client used for Claude API requests.